The browser use tool's standing under zero data retention (ZDR) is "eligible," though restrictions apply to Covered Models. It is a client-side tool: Claude requests actions on webpages, and your application performs them in its own browser. Anthropic does not run those browser actions, and it does not retain page content beyond standard API handling. The tool's type in a Claude Messages API request is `browser_toolset_20260801`.